**On-demand compaction versus threshold compaction versus context editing**

On-demand compaction, a Claude Messages API feature, starts when the application asks for it: Claude writes a summary, and the summary replaces the conversation's earlier messages. Threshold compaction, a Claude Platform feature, is automatic. Once the conversation reaches a token threshold, the API summarizes older context inside the request. Context editing, also in the Messages API, takes another approach and clears selected content from the growing history, for example old tool results or old thinking blocks.